A review and a limited watch (Claude's continuing work on a pull request), but no commit, push, or replies: that is what some Claude Code sessions can get on GitLab, Bitbucket, and Azure DevOps. It applies when you use a Claude API key or belong to a HIPAA-ready organization. It also applies, for now, to sessions through a cloud provider like Amazon Bedrock or a Claude apps gateway. GitHub has no such restriction, and anyone with the `/ship` command there gets all three.